Sofia, a database administrator, got log details from the Slack assistant in the incident channel this morning. In a thread in her own team's channel, a similar request fails, and she wonders whether her permissions changed.

With Claude Tag (@Claude in Slack), access follows the channel, not the person. What Claude can reach is decided by the channel the request comes from. A failed probe in a thread probably means the channel is outside the scope of the access bundle, the service-account credentials an Owner provisioned for Claude Tag. Sofia can retry from the on-call channel.

Anthropic's On-Call Kit applies the same rule to its optional weather routine in TAG-SETUP.md. The channel that the routine posts to and the Slack canvas holding its report page must both be inside the bundle's scope.